**Resuming a coding project across agent sessions**

When a software project is too long for one agent session, the next session needs a recorded state to start from. Files planned in advance provide it, and they are preferred over notes jotted down ad hoc in the middle of the work. With a deliberate setup, the last thing one session records becomes the point where its successor resumes, so the stored files function as a means of recovery. For the memory tool on the Claude API, which persists Claude's files between sessions, this approach is named the multisession software development pattern.